Dockets, rulings, verdicts and filings from state trial courts in the United States can be reached directly by Claude through a plugin in the Claude marketplace. The marketplace listing claims that the dataset holding these records is the largest state trial court dataset in the U.S. The plugin that provides this access is Trellis, which is aimed at trial court litigators.